An in-house privacy lawyer receives a vendor's contract addendum and sees that it lets the vendor move personal data from one country to another. She wants to know which legal rules cover those moves today.

She can review it with the dpa-review skill, part of the privacy-legal plugin in Anthropic's claude-for-legal repository:

```
/privacy-legal:dpa-review customer-dpa.pdf
```

The skill reviews a Data Processing Agreement (DPA) against a team's playbook. When the DPA contemplates cross-border data transfers, it tells Claude to research the currently operative transfer mechanism requirements for each applicable corridor, meaning each origin and destination pair. The research targets what is operative now because adequacy decisions, versions of the Standard Contractual Clauses and required supplementary measures change over time. Like every output of the plugin, the result is a draft for attorney review.